**The `agent.custom_tool_use` branch that starts the deploy**

`agent.custom_tool_use` is the event that triggers background work in the Python client from the Claude Managed Agents (beta) async tools tutorial. On seeing it for the custom tool `deploy`, the client launches a thread and sends the agent another message right away:

```python
case "agent.custom_tool_use" if event.name == "deploy":
    threading.Thread(target=deploy, args=(event.id, event.input)).start()
    send_message("While that runs, draft the release note.")
```

Here `send_message` posts a `user.message` event, and `deploy` posts a `user.custom_tool_result` event once the work is ready. One session can therefore draft the release note while the deploy is still running. The client skips permission outcome checks, so use it only with tools on `always_allow`.